Turning "we could not see it" into "it was bad" is the failure that the claude-for-manufacturing plugin's `absent-is-not-zero.md` exists to stop. It happens when a trend chart plots a day with incomplete inputs as a low day. For the morning plant pulse, the pulse day record contract rules this out: an incomplete day is shown as a gap and is never treated as a zero. The field value that identifies such a day is:

```yaml
data_complete: false
```